**Why the first question about a large file feels slow**

Tomás runs a support desk app that loads a thick equipment manual and passes it to the Claude API with each technician's first question. He has marked the manual for caching, yet that opening question still lags.

The order of events explains it. With standard prompt caching, nothing reaches the API until the technician has finished typing and submitted. That single request must then load the context into the cache and also generate the response. The typing time goes unused.

The Claude Cookbook's demonstration of May 15, 2025 recorded this baseline with about 150k tokens of SQLite source: 0 cache read input tokens, 151629 cache creation input tokens, and 20.87 seconds to the first token. The Cookbook's remedy for Tomás is speculative prompt caching, which starts warming the cache while the technician types.